**Q: Can a here-string leave my secret on disk? I'm sending `auth` to `ant beta:vaults:credentials create` with `<<<"$body"`.**

It can: a here-string may put the body in a temp file. For a body in which a required field holds a secret, Anthropic's `ant` CLI has a better form:

```sh
printf '%s' "$body" | ant beta:vaults:credentials create ...
```

The pipe avoids that temp file. Pipes normally carry a risk with `ant`, because it checks stdin once, waits at most 10 ms, and can send a request without the body and without a warning. Here the failure is safe. `auth` is a required field on this beta command, so if `ant` misses the body, it stops and sends nothing. That protection depends on a required field being in the piped body.